**The value-creation command: description and argument**

The value-creation slash command belongs to the private-equity vertical plugin in Anthropic's anthropics/financial-services GitHub repository, where a vertical plugin bundles skills, slash commands and data connectors for one area of financial services. Its definition lives at `plugins/vertical-plugins/private-equity/commands/value-creation.md`. The front matter, the metadata block that opens the file, describes the command's job and hints at its one argument, a company name, which is optional:

```
---
description: Build a post-acquisition value creation plan
argument-hint: "[company name]"
---
```